**We run on Claude Platform on AWS and on Microsoft Foundry hosted on Azure. Can one model give us progress updates in both?**

Yes, three can: Claude Opus 5.5, Claude Sonnet 5.6 and Claude Sonnet 5.5. Those are the only models with progress updates on Microsoft Foundry (hosted on Azure), and all three are also covered on AWS.

Claude Platform on AWS has a longer list: Claude Fable 5.2, Claude Fable 5.1, Claude Fable 5, Claude Opus 5.6, Claude Opus 5.5, Claude Sonnet 5.6 and Claude Sonnet 5.5. No Mythos model is included.

On both platforms the feature, which shows Claude's short notes between tool calls, is in beta on the Messages API. Set `thinking.display` to `"updates"` and send `thinking-display-updates-2026-08-18`.